**Privacy triage before assessment: the use-case-triage skill**

Anthropic's GitHub repository anthropics/claude-for-legal includes the privacy-legal plugin, also called the Privacy Counsel plugin. One of its skills, use-case-triage, answers the question that arises before anyone runs a privacy impact assessment (PIA): "does this thing even need one?" The skill quickly sorts a data processing activity by whether it can proceed, needs a PIA, or needs a mandatory GDPR data protection impact assessment (DPIA). Along the way it brings conflicts with the privacy policy to the surface and points the user to the right next step.

Triage comes earlier than PIA generation and takes less time. It produces no assessment of its own. Its job ends at deciding whether an assessment is needed and on what terms, and the plugin's separate PIA generation skill does the deep work. When triage concludes that an assessment is required, it offers to carry on into PIA generation.

The checks follow a fixed sequence. A vague description of the activity is clarified first. The house trigger check comes next, meaning the company's own criteria for when a PIA is needed. The mandatory DPIA check follows if GDPR is in the regulatory footprint, and the privacy policy conflict check comes last.

The result is a single classification chosen from four: PROCEED, PIA REQUIRED, DPIA MANDATORY or STOP. The label is accompanied by the reasoning behind it, a conditions table if one is required, and cross-plugin handoffs. As with every output of the plugin, Anthropic's README describes the result as a draft for attorney review and not a legal conclusion.